# A Planning Conversation: Reading Shelf Labels from Store Video with Claude

**Priya:** We have walkthrough videos of store aisles, and we want product names and prices. Can the Claude API help?

**Tom:** Yes. Claude Opus 4.5 and Claude Opus 4.6 can analyze a video once it is broken up into frames. They also beat previous Claude models at image processing and data extraction, particularly with multiple images in context. The same improvement makes them more reliable with screenshots and UI elements in computer use, though we don't need that here.

**Priya:** A price label is a small part of each frame.

**Tom:** Then we give Claude a crop tool or an agent skill, so it can "zoom" in on the relevant region. Testing showed consistent uplift on image evaluations when it could do that. Anthropic's recipe is at https://platform.claude.com/cookbook/multimodal-crop-tool.

**Priya:** Is this one request or several?

**Tom:** With adaptive thinking and subagent orchestration, current models such as Claude Opus 4.6 do most multistep reasoning internally. Prompt chaining, where a task becomes a sequence of API calls, helps when we need to inspect intermediate outputs or enforce a particular pipeline structure. Do we?

**Priya:** I want to see the first extraction before anything corrects it.

**Tom:** That is a reason to chain. We can use self-correction, the most common pattern:

1. Call one drafts the table of products and prices.
2. Call two has Claude review the draft against our criteria, such as one price per product.
3. Call three has Claude refine the table based on that review.

**Priya:** And if the review finds nothing?

**Tom:** Each step is its own API call, so we can branch there and skip the third. We can log or evaluate the output at any step too.